**How to build, check and deliver a digest with the S&P Global funding-digest skill**

The funding-digest skill in the S&P Global plugin (anthropics/financial-services repository) ends with three steps that Claude follows once deal data is in hand.

**1. Build.** Start from this pptxgenjs skeleton and fill in each commented part in order:

```javascript
const pptxgen = require("pptxgenjs");
const pres = new pptxgen();
pres.layout = "LAYOUT_16x9";
pres.title = "Deal Flow Digest";

const slide = pres.addSlide();
const SLIDE_W = 13.33; // 16:9 slide width in inches

// 1. Dark header bar with title and period
// 2. Stat cards row (4 cards: Total Raised, # Rounds, Avg Pre-Money, Largest Round)
// 3. Key takeaways section with logos (include valuation context)
// 4. Top deals table with Announced, Closed, Pre-Money, Post-Money columns and Capital IQ deal links
//    - Center the table: x = (SLIDE_W - tableWidth) / 2
// 5. Footer

pres.writeFile({ fileName: "/home/claude/deal-flow-digest.pptx" });
```

Shadows and repeated styles should come from factory functions, not shared objects, in line with the pptxgenjs pitfalls guidance.

**2. Check.** Run `python -m markitdown deal-flow-digest.pptx` and verify the text, numbers, company names, valuation figures and deal links. Then render the slide to an image:

```bash
python /mnt/skills/public/pptx/scripts/office/soffice.py --headless --convert-to pdf deal-flow-digest.pptx
pdftoppm -jpeg -r 200 deal-flow-digest.pdf slide
```

Inspect it for overlapping elements, text overflow, misalignment, low contrast and badly sized logos. Confirm that each Capital IQ URL carries the right transaction ID. At least one fix-and-verify cycle must happen before the slide is declared done.

**3. Deliver.** Copy the final `.pptx` to `/mnt/user-data/outputs/` and share it with `present_files`. Accompany it with a summary of 2–3 sentences that gives the number of rounds and the total raised across the sectors, names the single most notable deal and its valuation, and flags worrying trends such as down rounds or valuation compression.